**I'm tired of babysitting pull requests: commit, push, open the PR, wait for checks, fix comments. Can Claude Code take that over? We're on GitLab.**

The `/ship` skill is built for that, and GitLab is supported along with GitHub, Bitbucket, and Azure DevOps. Its form is `/ship [level] [pr] [+bot]`, with every argument optional.

It commits and pushes your work where it's able to, opens a pull request if your branch doesn't already have one, and then reviews the change. After that, Claude keeps watching the pull request within the same session and pushes fixes for review feedback and for failing checks. When you want the watch to end, run `/ship stop`.